A user's question can be added to a Claude API message without editing the context block that is marked for caching. The question becomes its own `"type": "text"` block, placed in `content` after the block with `cache_control`. The Claude Cookbook's speculative prompt caching notebook from May 15, 2025 does this in Python on a duplicate of the context message, which leaves the original intact. The duplicate is made with `copy.deepcopy(initial_message)`.

```python
user_question = "What is the purpose of the BtShared structure?"
full_message = copy.deepcopy(initial_message)  # context block with cache_control
question_block = {"type": "text", "text": f"Answer the user's question: {user_question}"}
full_message["content"].append(question_block)
```